# Tool use in the Message Batches API

The Message Batches API supports tool use in the Claude Messages requests it processes asynchronously. Support extends to all server tools: web search, web fetch, code execution, MCP connectors, advisor, and tool search. Async tools are the exception, as they aren't available in batch requests. A batched request that includes the `wait_20261101` tool, or that puts a `status` field on a `tool_result` block, gets a validation error.